Does your organization need the encrypted copy of its prompts, responses, and model reasoning (Sealed Safety Data) kept in a cloud account it owns, while still using Claude's most capable models? The option built for that case also puts your own staff in charge of reviewing Safety Cases, meaning cases flagged by automated safety monitoring. Owning the storage and doing the review always come together. Anthropic offers this to eligible organizations in beta as Enterprise Frontier Safeguards (EFS).